# Who is in the Binder Gauntlet developability panel

Binder Gauntlet, a guide and skill in Anthropic's `anthropics/life-sciences` repository, helps design and check de novo miniprotein binders. Its back-tests page (`binder-gauntlet/backtests.md`) supplies a reference panel against which a design's computed developability descriptors can be read. The panel holds 24 proteins, all with public sequences, in two groups.

Sixteen are marketed or clinical-stage: anakinra, aprotinin, desirudin, ecallantide, bivalent caplacizumab, one single domain of caplacizumab, ozoralizumab, vobarilizumab, brolucizumab, the KN035 single-domain antibody, the Fv (variable-region) constructs of atezolizumab, durvalumab, avelumab and BMS-936559, Neoleukin-2/15, and the adnectin domain of taldefgrobep alfa.

Eight are research proteins. Some are published de novo binders and folds: the PD-L1 binders DBL1_03 and DBL2_02 (PDB 7XYQ, 7XAD) and Top7 (PDB 1QYS), which is a fold and not a binder. The rest are engineered scaffolds that stand in for clinical scaffold drugs of the same classes whose sequences are not public: an anti-EGFR adnectin (PDB 3QWQ), the anti-HER2 DARPin H10-2-G (PDB 4HRN), an unselected consensus DARPin (PDB 2QYJ), the anti-HER2 affibody ZHER2:342 (PDB 3MZW) and an anti-CTLA-4 anticalin (PDB 3BX7).

Proteins that are not size-matched were kept out of every range. That rule excludes the full heavy and light chains of atezolizumab and durvalumab, and the complete 340-residue taldefgrobep alfa chain, half of which is an antibody constant region. It also excludes obligate-oligomer subunits such as designed nanoparticle components, because their free surface is an assembly interface. A reviewer may still want these proteins as context.